**Connecting over a DevTools URL: where do the checks execute?**

If you attach to a browser through a DevTools URL, use one from a hosted browser service, or run it in another container, your URL policy, your request interception, and your `confirm` approval callback do not move to the browser's machine. They continue to run in the process where the Claude SDK runs. What these setups have in common is that the browser's filesystem is separate from that process. The beta browser toolset for Python and TypeScript calls such a browser a remote browser.